**Case study: a second attempt at installing the self-hosted Claude Managed Agents server**

An operator installing the `cma-server` Helm chart on Kubernetes copied the example values and left the sample database address, `10.20.0.5`, in place. Her PostgreSQL server was at `10.30.0.7`, and her first `helm install` failed.

Before retrying, she ran `helm uninstall` for the `cma-server` release. That step is required whenever a first install fails.

While fixing the host, she noticed that the file had no `release` line. Its absence doesn't stop an install, so it hadn't caused the failure. It would have blocked her later, though, because without it the chart refuses every `helm upgrade`, including one that changes nothing but a setting. Her images were tagged `1.2.3`, so she added that version at the top level. She kept `require_auth`, since her database stores passwords as SCRAM. For a database that doesn't, the setting is left out.

```yaml
release: 1.2.3
earlierNames: false   # a new install
image:
  registry: us-docker.pkg.dev/my-project/cma
database:
  url: host=10.30.0.7 port=5432 user=cma_server dbname=cma_server sslmode=require require_auth=scram-sha-256
environments:
  - name: default
    namespace: cma
```

From the top directory of the release archive, she installed again and read the job's log:

```bash
helm install cma-server kubernetes/server/chart --namespace cma-server -f cma-server-values.yaml --wait
kubectl -n cma-server logs job/cma-server-environment-default
```

The log held one line starting `filled Secret cma/cma-environment`, which is the expected output. The install had created the environment `default` and stored its key in the Secret `cma-environment`. That Secret is in `cma`, the sandboxes' namespace, not in `cma-server`.